There is no need to wait for Anthropic's automatic recovery checks once your AI security server is healthy again after a circuit breaker trip. Those checks also can't be counted on in every case, since configuration changes made by an Owner stop them. In a Claude Enterprise organization, the only kind with Inference hooks, an Owner can resume enforcement whenever they choose by turning **Enforce verdicts** back on.